## The Life of a Zoom Rivet App, in Order

The rivet-sdk skill in the partner-built Zoom plugin (`anthropics/knowledge-work-plugins`) orders the work of building a Node.js/TypeScript app on Zoom Rivet into eight steps. A module client, below, is one of Rivet's clients such as `ChatbotClient` or `TeamChatClient`.

**Step 1, select modules.** The developer chooses which module clients the app needs.

**Step 2, pick the auth model.** This choice is made module by module.

**Step 3, configure client options.** `clientId` and `clientSecret` are required, and `webhooksSecretToken` is often required. Five more options are conditional: `accountId`, `installerOptions`, `receiver`, `port` and `tokenStore`.

**Step 4, register listeners.** A listener ties an event to a handler function. The generic form is:

```js
webEventConsumer.event("event_name", handler)
```

Shortcuts such as `onSlashCommand`, `onButtonClick` and `onChannelMessagePosted` can be used where they are available.

**Step 5, start servers.** This call returns the server handler/address:

```js
await client.start()
```

An app with several modules should give each one a unique port.

**Step 6, wire Marketplace subscriptions.** Event subscriptions in the Zoom Marketplace are pointed at the app.

**Step 7, process API calls and events.** The running app now calls Zoom and reacts to events.

**Step 8, operate and upgrade.** The skill advises persisting OAuth tokens and state so that restarts are stable. For version upgrades, it recommends a changelog plus TypeDoc workflow.